Marcus, a solo DevOps contractor, deploys Claude apps gateway to Amazon ECS for a client. The task stops with `ResourceInitializationError`, and the gateway has logged nothing that he could use to debug.

A stop this early has two possible causes. Either the ECS execution role can't read the gateway's secrets in AWS Secrets Manager, or the private subnets have no network path to Secrets Manager or Amazon ECR.

For the permissions cause, Marcus grants the execution role `secretsmanager:GetSecretValue` on the ARNs of the three `gateway-` secrets. The gateway's AWS example keeps the JWT signing key, the OIDC client secret, and the Postgres URL in Secrets Manager. If the grant is already correct, he checks egress next: a NAT gateway, or interface endpoints for Secrets Manager, ECR, and CloudWatch Logs plus an S3 gateway endpoint.